A chief financial officer asks for a link showing only large dollar transfers, fifty thousand and up, with no ceiling. The link he gets back has a comma dangling after the number, and he suspects a typo.

The comma is required. In a TRES Finance ledger URL, the range parameter `amountBetween` has the form `<min>,<max>` and always contains exactly one comma, even when one side is open. The tres-ledger-link skill in the TRES Finance plugin for Claude Code lists three shapes: `100,500` is a range, `100,` means at least 100, and `,500` means at most 500.

The skill's worked example for USD-only transfers of 50k or more is:

```
https://<subdomain>.tres.finance/ledger?assetClasses=FIAT&amountBetween=50000,&amountAsset=USD
```

Here `assetClasses=FIAT` selects the fiat asset class, and `amountAsset` is the single asset ID that pairs with `amountBetween`.